**Stating the planned production time definition**

Claude for Manufacturing's `daily-production-report` skill tells Claude where to find the denominator for availability, which is run time divided by planned production time. The plugin's `onboarding` skill captures the definition of planned production time per site, and Claude is to read it from the `## Plant context` block and state it in the report. The skill's reason is comparability: two plants computing availability against different denominators cannot be compared, and neither can one plant before and after a change of definition.